At a construction-equipment rental firm, a developer copied the settings of an ordinary web certificate to make a root for Claude's fleet-availability tools. The result lists some permitted key uses, though not signing certificates, and has no field that identifies its own key.

Two extensions need correcting before this can be your certificate authority (CA) on an MCP tunnel in Claude Enterprise. `KeyUsage` must include `keyCertSign`, the value for signing certificates. A `SubjectKeyIdentifier` must also be present.

That second extension matters beyond the CA itself. Any server certificate that you issue for the tunnel must have an `AuthorityKeyIdentifier` that matches the CA's `SubjectKeyIdentifier`, so a root lacking the identifier leaves nothing to match. The developer recreates the root with both extensions, issues the server certificate from it, and compares the two identifiers.